After subagents have reported, a short recap needs no further fan-out. Claude's Python orchestration mode example handles this without starting a new conversation: it keeps the same `ModeAgent` object, the class that holds the message history, and disables the mode midway. Running the script once therefore covers both states, on for the main task and off for the summary. With the mode off, the Workflow tool returns to per-request opt-in. The switch is the `set_mode` call:

```python
agent.set_mode(False)
print(agent.turn("Briefly summarize what you found above, no fan-out needed."))
```